**Raising a deployment's cap while a run is in progress**

A run is underway at a $20 cap when you update its Claude Managed Agents (beta) deployment to allow $50. The running session keeps $20, and the next session the deployment starts gets $50. What you send in that update is no different from what a session accepts: `"type": "limit"` along with `"max_list_cost": {"amount": "5000", "currency": "USD"}`, where the amount counts cents. Both the create and the update request for a deployment accept this shared `budget` object.